`org_cowork_mcp_always_allow_disabled` is the Claude Compliance API activity type that records the "Always allow" option for connector tools in Cowork being disabled for the organization. After this change, every use of a connector tool that can make changes requires approval. Connector tools that are read-only are not affected. The activity appears in the paginated list returned by `GET /v1/compliance/activities`.